**Guarding a database migration when the agent keeps working**

Imagine a Claude Managed Agents agent with two custom tools, one that asks a teammate for sign-off and one that runs a migration. When the session has async tools, the agent goes on with its other work while the sign-off call is pending, so that call does not keep the migration from running. The protection has to sit where the action happens. Either have your migration code verify the approval itself, or mark the migration tool with `always_ask`.